**Swapping one plugin for another while a Claude Tag session is running**

You replace an old plugin with a new one on a Bundle while a session is still active. That session won't get the new plugin, and it may hold on to the old one. To check the swap, look at a session started after the change, since those use the updated list. This timing applies to Update Bundle Plugins, the request that sets a Bundle's plugins in the Claude Tag API (beta, available to Claude Enterprise organizations only).